**Q: I want to build a log of which MCP tools my Managed Agents session called and what came back. Which events do I need, and how do I pair them up?**

Use two event types from the beta Claude Managed Agents endpoint `GET /v1/sessions/{session_id}/events`. The `agent.mcp_tool_use` event is emitted when the agent invokes a tool provided by an MCP server. It gives you `mcp_server_name` (the server providing the tool), `name` (the MCP tool), `input`, and an optional `evaluated_permission`, the evaluated permission policy for the invocation.

The outcome arrives separately as an `agent.mcp_tool_result` event. To pair them, match the result's `mcp_tool_use_id` to the `id` of the `agent.mcp_tool_use` event. Passing both type names in the `types[]` query parameter limits the list to these events.